**Q: New to this. I need to log in to an MCP server from a Claude Code session that runs in the background. A teammate says it's blocked even when you have the session open in your terminal.**

Your teammate is describing v2.1.208 through v2.1.212. Those versions refused `/install-github-app`, the `/mcp` settings list, and MCP (Model Context Protocol) authentication actions in a background session, even with a terminal attached.

Claude Code v2.1.213 made all three work while a terminal was attached. In that release they were refused only when nobody was attached, with a message telling you to attach and run the command again. To attach, open agent view (research preview) with `claude agents` and enter the session's row, then run the command there.